**Can someone give me a cheat sheet? For each place we can run Claude in a cloud, which thing do we link to Anthropic?**

Here is the mapping for linked cloud accounts, read from the platform side:

| Where you use Claude | What you link |
| --- | --- |
| Amazon Bedrock | AWS account |
| Claude Platform on AWS | AWS account |
| Claude Models on Google Cloud (Anthropic managed) | Google Cloud project |
| Claude Models on Google Cloud (Google managed) | Google Cloud project |
| Claude in Microsoft Foundry | Azure subscription |

A link proves to Anthropic that you administer the account, project, or subscription, so programs that your organization is approved for can apply on the covered platforms within it.